**Before and after: five behaviors in Claude Code 2.1.348**

The table sets the earlier behavior of Claude Code, Anthropic's agentic coding tool, beside version 2.1.348 for three features.

| Feature | Earlier | In 2.1.348 |
|---|---|---|
| Artifact tool publishing size | 16 MiB for pages and text files, 15 MiB for other files | Up to 23 MiB for pages and files |
| `MEMORY.md` in auto memory | Presented to Claude as instructions to follow exactly | No longer presented that way; strict rules go in `CLAUDE.md` |
| Prompt after auto mode blocks a command with pipes or `&&` | Could be allowed only once | Can be allowed for the session |

A related permission improvement covers `claude -p` and `dontAsk` mode: if a rule allows a program but not through `xargs`, Claude now calls the program directly where it previously gave up.

Two more changes come with a switch for adjusting them.

The `/code-review` command, in the terminal and in the cloud, now looks for missed bugs and hides minor findings. This applies on Opus 5.5 and Fable when effort is below max. Adding `--include-nits` or `--include-pre-existing` brings the hidden findings into view.

OpenTelemetry data on cost, tokens and API requests now names third-party plugins and their skills, provided you're signed in to Claude. One variable keeps those names out:

```bash
OTEL_LOG_TOOL_DETAILS=0
```